An astronomy club's volunteer maintains a night sky newsletter generator on Claude Platform on AWS. He wants it to pull only from observatory websites, may later turn it into an agent, and wonders whether his platform or his choice of Claude model rules that out.

Neither does. The feature is web domain restrictions: `allowed_domains` or `blocked_domains` lists for the `web_search` and `web_fetch` tools. Three platforms share the same support: the Claude API, Claude Platform on AWS, and Claude Models on Google Cloud (Anthropic managed).

| API | Status | Models |
| --- | --- | --- |
| Messages API | Available | All models |
| Managed Agents | Beta | All models |

Today he can set `allowed_domains` on the `web_search` tool in his Messages API request. For the agent version, he sets it on the agent toolset entries, sends the `managed-agents-2026-04-01` beta header, and keeps each list to 64 ASCII domains with no paths for `web_fetch`.